# Memo: forecasting spend before we enable async tools

**To:** the team that owns our agent budget
**About:** Claude Managed Agents (beta, header `managed-agents-2026-04-01`)

We plan to create sessions with `async_tools` set to `{"type": "enabled"}`, so that our agent can answer users while slow tools run. The agent then makes tool calls from short scripts that it writes. The forecast needs four adjustments.

**1. Input tokens per request.** The server gives the agent two tools of its own: one starts scripts, and the other waits. Both definitions are counted in the input tokens of each model request.

**2. Number of requests.** Whenever a script produces output, the agent can read that output in a new model request. A script that gives output several times can therefore lead to several requests.

**3. Runtime.** Runtime accrues whenever the session is `running`. Minutes in which the agent merely waits for a script, or for a call that the server runs, belong in the estimate. Minutes spent waiting for our own client to answer a call don't, provided that nothing else runs and the session is idle.

**4. Headroom above the budget.** A session budget has to go in the request that creates the session, because it can't be added later. Its amount is in cents, so "500" means $5. The server compares spend with the budget before each model request and each time a script makes a call. Work that is already open can continue at the cap, so the session's list cost can pass the budget. The forecast shouldn't use the budget figure as a guaranteed maximum.

The async tools setting itself is fixed at creation too, so both decisions are made in one request.